**Confused about `strict`. One coworker says Claude requires it via the OpenAI SDK, another says Claude ignores it. Who's right?**

Both are, about different places in the request. In the Claude API's OpenAI SDK compatibility layer, `strict` depends on where it appears.

For `response_format`, it is required. The only accepted form is `json_schema` with `strict: true`, and a request that sets `json_object` or `text` returns a 400 error.

For function calling, `strict` is ignored. The tool use JSON that comes back is not guaranteed to follow the schema you supplied, even when the function is marked strict.

If your tools need schema enforcement, the compatibility layer can't give it to you. Use structured outputs in the native Claude API instead.